**Q: Code review question. A teammate's Admin API script registers our new EFS bucket and then immediately attaches it to the workspace. Anything missing?**

Two things. For Enterprise Frontier Safeguards (EFS, in beta), the Admin API sequence for changing a customer-owned Amazon S3 bucket is register, activate, attach, so the script has skipped activating the new bucket. The attach request then carries the new bucket's ID. The second gap is the workspace's `inference_data_privacy.transcripts_storage` field. If it names the old bucket, the script should set it to the new bucket's ID in that same attach request. Make sure the script doesn't detach the old bucket first, since new Sealed Safety Data can then go to Anthropic-managed storage. On Claude Platform on AWS, ask your Anthropic account team before changing the bucket.